A Model Context Protocol (MCP) 2026-07-28 server does not need to state explicitly that a tool call succeeded. A `CallToolResult` returned for `tools/call` with no error flag counts as a successful call, because the flag's assumed value is false. To signal that the call ended in an error, the result sets that optional boolean to true. The flag is named `isError`.